Ingrid maintains a billing service, and for months she has kept a spreadsheet of who must sign off on which kinds of change. People still merge before the right reviewer has looked.

Claude Approvals fits this job. On each pull request that it evaluates, it adds a check named **Claude Approvals**. That check reports who still has to approve the pull request, and it works this out from a policy file kept in the repository, so the rules sit next to the code instead of in Ingrid's spreadsheet.

The blocking comes from GitHub. On branches that require the **Claude Approvals** check, GitHub can block the merge until the check passes. Ingrid therefore needs both pieces: a policy file in the repository, and a target branch that requires the check.